A company-wide SDK upgrade may have to skip one service: the one that calls a Claude model numbered 4.6 or lower on Amazon Bedrock. That service holds its SDK at the present version, or, if it sets the API version itself, goes on sending the version it sends now. The limit comes from Bedrock availability, where Claude API version `2026-10-21` exists only for Claude 4.7 and later models. The service can join the upgrade once its calls have been moved to one of those models.